**Our eval set is all hand-written prompts. Can we base it on what people really send to Claude?**

Yes. Building evals from real traffic is one of the uses of OpenTelemetry traces from the Claude API and the Anthropic SDK. A trace is the full record of one request through your system, and you view it in your existing observability platform.

Claude requests don't have to sit apart from the rest of your telemetry, either. Each one can appear inside your application's own traces, linked to the user or the feature that sent it. If your product has a search assistant and a drafting tool, for example, that link tells you which of them a given request came from.